**One user, one chat, so which "different conversation"?**

*I'm the only person testing this prototype and I've had a single thread open all day. Claude Haiku 5.5 on the Claude API still says a thinking block "is bound to a different conversation". There is no other conversation.*

You don't need a second one to get this 400. In that message, "a different conversation" means that the content before the thinking block differs from what was there when Claude produced it. The preserved-thinking prefix check behind the error does not compare sessions or users. A lone thread can therefore fail it: if your code altered something ahead of the block, or left out or moved a thinking block between others, the check fails. Look for an edit to the request content, not for crossed sessions.